**A self-hosted agent lists a web tool but has no web access**

Suppose an agent on a self-hosted Claude Managed Agents server shows a web tool in its definition, runs without errors, and never uses that tool. One cause is the backend: when the inference provider or gateway format lacks support, agents run as if the tool were absent. For example, `vertex` does not support `web_fetch`, and `bedrock` supports neither `web_fetch` nor `web_search`. Web access for these agents has to come another way, either through an MCP server or through a custom tool.